**Pre-launch checklist: thinking summaries with an Opus or Sonnet model**

Work through this list before releasing a feature that streams a summary of Claude's thinking (the `thinking` parameter with `display` set to `"summarized"`) using a Claude Opus or Claude Sonnet model.

- [ ] **The platform is covered.** Streaming thinking summaries is stable on the Claude API and on Microsoft Foundry. On the Amazon side it is stable on Amazon Bedrock, Amazon Bedrock (bedrock-runtime) and Claude Platform on AWS. Claude Models on Google Cloud has it as stable in both forms, Anthropic managed and Google managed.
- [ ] **A Sonnet model is one of the four supported.** They are `claude-sonnet-4-6`, `claude-sonnet-5`, `claude-sonnet-5-5` and `claude-sonnet-5-6`.
- [ ] **An Opus model is one of the seven supported.** From the 4 series, these are `claude-opus-4-5-20251101`, `claude-opus-4-6`, `claude-opus-4-7` and `claude-opus-4-8`. From the 5 series, they are `claude-opus-5`, `claude-opus-5-5` and `claude-opus-5-6`.
- [ ] **Someone has checked whether the model sends late summaries.** Claude Opus 5.6 and Claude Sonnet 5.6 hold the summary until the reasoning has ended, so a streaming loop prints it after a pause.
- [ ] **The wait has something to show.** If the model is one of those two, use thinking titles, the feature for displaying status during that pause.
- [ ] **Follow-up turns keep the signature.** A thinking block's signature streams last, so the final message is built with the SDK's helper, which retains it.